**Progress update or silence: which text closes the pause**

A migration job on the Claude Messages API was answered as running, and Claude called `wait`. If the job sends progress but hasn't finished, the message carries a late result that is still running, and the recommended answer is `A result arrived.`, the same as for a final outcome. If nothing has come and the application answers without holding at all, the count of whole seconds is zero:

```json
{ "type": "tool_result", "tool_use_id": "toolu_02", "content": "No news. The wait ended after 0 seconds." }
```

Anthropic recommends this async tools wording so Claude knows how the wait ended, though the API accepts other text.